Before a sprint begins, a project coordinator at a university's alumni office wants a checklist of everything her developers need in hand to put live events inside the alumni website.

The `zoom-meeting-sdk-web` skill in the partner-built Zoom plugin lists four prerequisites for the Zoom Meeting SDK for Web. The team needs a Zoom app with Meeting SDK credentials from the Zoom Marketplace at marketplace.zoom.us. From those credentials it needs the SDK Key, also called the Client ID, and the Secret. A modern browser is required: Chrome, Firefox, Safari or Edge. The last item is a backend auth endpoint for signature generation, which means server work belongs in the sprint plan alongside the front end. For help with JWT and signature generation, the skill points to the plugin's zoom-oauth skill.